**Writing a status script for my background sessions. I found `~/.claude/jobs/`, so should I just parse what's in there?**

Don't build on those files. For a script or any other program that needs the state of Claude Code background sessions, call the agents command with the JSON flag instead:

```bash
claude agents --json
```

Without the flag, `claude agents` opens agent view, the full-terminal screen (in research preview) meant for a person to watch and reply from. The `--json` form is the one intended for programmatic reads, and it's what you should use in place of the files under `~/.claude/jobs/`.